**How fast can I call the Files API?**

*We have a backlog of several thousand documents to push to the Claude Files API. Since uploads are free, can I send them all at once?*

Free doesn't mean unthrottled. File-related API calls are limited to approximately 500 requests per minute, so pace your uploader to stay within that rate. At about 500 calls a minute, 5,000 single-file uploads take roughly ten minutes. The figure is approximate, which is a reason to leave some headroom instead of aiming for exactly 500.

The limit is stated for file-related calls in general and not for uploads alone, so account for your other file calls when planning. If your workload needs more, request a higher limit by contacting Anthropic sales at sales@anthropic.com.